**What files does Claude Cowork need for an engagement survey readout, and where does the finished brief end up?**

Gather three files in a single folder on your machine: the raw survey CSV, the org roster used for segmentation, and last cycle's brief. Then point Claude at that folder, which becomes the working folder. An example layout:

```
People / engagement-Q2
  engagement-q2-export.csv
  org-roster-apr.csv
  q1-people-brief.docx
```

Claude reads from the folder and writes the People brief and action plan back into it, so the output is saved beside the data it came from. Because the export and the roster are both there, the breakdowns by team and tenure come from your real org structure.